**Q: Saypage plugin for Claude: which skills?**

The Saypage listing in the Claude marketplace shows these six skills under "What's included":

- `carousel-post` plans and builds an Instagram carousel.
- `comment-replies` answers comments on your own Instagram posts.
- `content-calendar` plans your Instagram week.
- `dm-writing` writes the messages and button labels of a Saypage comment-to-DM automation.
- `funnel-review` reviews and optimizes keyword funnels that are already running.
- `instagram-caption` writes an Instagram caption that works before the "… more" cut.

Alongside them, the listing shows the Saypage connector, which connects to api.saypage.ai.